**Q: The entry probe of my Claude cost walk was cheap, but it failed and the follow-up runs keep getting pricier. Did I set something up wrong?**

That is expected. The staircase walk over model tier × effort limits spending through an incumbent: the passing cell on record, whose cost c* caps later steps to cells projected below it. Until something passes, no incumbent exists. Each fail on the top row moves you right to higher effort, cost rises with effort within a row, and there is no c* to stop it. That stretch is cost-unbounded by construction.

Only the entry cell, the top tier's cheapest, is budget-bounded. The uncapped stretch is what you pay for using the top row to test whether the eval is within the models' capability frontier.